Moving credit and portfolio management processes directly into AI-driven workflows is the goal that one Claude marketplace listing sets out for organizations. By the listing's account, the product gets there by pairing D&B business intelligence and financial risk insights with predictive analytics and workflow capabilities. The product making this claim is D&B Finance Analytics, and users need a license for it.